The consistency checks of the `/explore-data` skill, in the data analyst plugin of Anthropic's knowledge-work-plugins repository, look for five kinds of problem. Value format inconsistency is one concept written several ways, such as "USA", "US", "United States" and "us". Type inconsistency covers numbers stored as strings and dates in various formats. Referential integrity problems are foreign keys that match no parent record. Business rule violations include negative quantities, end dates before start dates and percentages > 100. Cross-column inconsistency is a case like status = "completed" while completed_at is null.